**Version 13.2.0 of the Anthropic C# SDK**

Version 13.2.0 of the Anthropic C# SDK was released on 2026-10-23 with two API features. The first was support for message threads. The second was usage and cost reports by dimension, and alongside that addition the older usage and cost reports were marked as legacy. The release came two days after 13.0.0, which added support for API version 2026-10-21.